Before signing off on a restructuring of his retailer's shopping agents, engineering manager Kwame wants to know which recommendations rest on proof and which are hunches.

The inventory in Anthropic's single-agent-loop-kit answers this with a `confidence` column beside each agent's verdict, the audit's decision about what happens to that agent. It has three levels. `high` means the code and the traces (production logs of agent calls) both show it. `medium` means only one of them does, or the traffic is inferred. `low` marks a guess that the owner has to confirm.

If Kwame's team has no traces, no row can be `high`, since that level needs both kinds of proof. Any `low` row tells him an owner still has to be asked.